**Q: I heard `/deploy-checklist` ships with fixed rollback thresholds for error rate and latency. What are the numbers?**

The template has no fixed numbers. The deploy-checklist skill, in the Engineering plugin of Anthropic's knowledge-work-plugins repository, lists three rollback triggers, meaning conditions for undoing a deploy, and each one has a placeholder to fill in:

```markdown
### Rollback Triggers
- Error rate exceeds [X]%
- P50 latency exceeds [X]ms
- [Critical user flow] fails
```

So you supply an error rate percentage, a P50 (median) latency limit in milliseconds, and the critical user flow whose failure should prompt a rollback. If a monitoring connector is available, the skill tells Claude to pre-fill the thresholds from current baselines.